**Where the agent's program executes**

An infrastructure engineer at a publishing house hears that the company's agent will soon write its own programs to coordinate many other agents across a backlog of manuscripts. Her first question is practical: where does such a program execute, and what is it called once it is going?

In Claude Managed Agents dynamic workflows, a beta feature announced on October 9, 2026, the server runs the program. The agent writes a program that sends many agents out in phases and merges their results, and the server runs that program in the background. This background execution is called a workflow run. So the roles are split: the agent is the author of the program, and the server is what runs it. To follow a run, she can read the `workflow_run.*` events through which each run reports on the session's event stream.